**Q: What does web search actually add when I'm using Claude for gift shopping?**

Three things. With Web Search enabled, Claude can find specific products instead of only naming a general type of gift. It can check whether local stores have an item available, which matters when you need presents this week. And it can surface gift ideas based on current trends and reviews.

So if your list says "rechargeable hand warmers," Claude can go looking for particular products that match. Web search is optional for gift brainstorming. If you have the new Claude experience, you won't find a toggle for it, because Claude searches the web when it helps.